Before her engineering group could adopt Claude Code, Marta, an engineering manager at a mid-sized software company, promised her director a short briefing on how far the vendor could be trusted. She had been collecting scraps from blog posts and forum threads into a spreadsheet, and none of it came from Anthropic itself.

Anthropic offers Claude Code users two places to find more trust and safety information, and one of them is the Anthropic Trust Center. Its address is:

```
https://trust.anthropic.com
```

The other is Anthropic's Transparency Hub at https://www.anthropic.com/transparency. Marta can set her secondhand notes aside and build the briefing from these two sites, since Anthropic itself points Claude Code users to them for trust and safety questions.